**Q: Surely Anthropic keeps some kind of master key that works against any self-hosted Claude Managed Agents server?**

It doesn't. Anthropic issues none of the credentials that a self-hosted Claude Managed Agents server accepts, and it holds none of them. Each credential that the server accepts has one of three origins:

1. You set it or created it.
2. Your identity provider issued it.
3. The server generated it itself.

An example of the third kind is the token that the server hands a worker with each piece of work. Workers are the programs that take work from the server and run the agent's shell and file tools in sandboxes. When you inventory who can authenticate to the server, those three origins make up the whole list.